**A heading alone does not satisfy an assertion**

An Agent Skill might produce a report with a section titled "Summary" and a single vague sentence under it. Against the assertion "includes a summary", that output fails, since it has the label without the substance. Borderline results like this get no benefit of the doubt when an eval's assertions are graded. The grading principle at work is to require concrete evidence for a PASS.